The material line in the cost buildup of the `quote-build` skill, part of Anthropic's Claude for Manufacturing plugin, is calculated as quantity × price, plus a scrap allowance. The allowance is included because a plant buys more material than the finished part needs: some of what is purchased is cut away or ruined. Material is the first of the seven lines the skill uses to build the cost of a quote.